**Q: What kind of machine do I need for the `ant` worker behind a Claude Managed Agents self-hosted sandbox? Do I have to open inbound ports? I'd like to try it on my Mac, where I have a recent Bash from Homebrew.**

The `ant` CLI worker, which runs the agent's tool calls for a self-hosted sandbox (beta), needs a Linux or macOS host with Bash located at exactly `/bin/bash`. For networking, outbound HTTPS is all it requires, so there are no inbound ports to open.

Your Mac qualifies, with two caveats. The worker's bash tool uses the system Bash 3.2 at `/bin/bash`, and installing a newer Bash through Homebrew doesn't change that. Also, if your sessions use memory stores, the macOS host has to be prepared for them first.